**The Claude-based grader's result on the example eval**

The Claude-based grader in the Claude Cookbook recipe "Building evals" (March 3, 2024) scored the recipe's open-ended example eval at about 66.67%, printed as `Score: 66.66666666666666%`. That eval had three questions: designing a workout, sending an email to Jane, and naming the 2024 Super Bowl winner. The recipe presented this particular run as the grader analyzing and grading the responses with a high level of accuracy while saving a human's time.